The file is on every machine and the JSON is valid, yet Henrik's Windows developers aren't being sent to the university's Claude apps gateway when they run `/login` in Claude Code. Henrik already manages other Claude Code settings through Group Policy.

That arrangement explains the symptom. When settings are delivered through Group Policy on Windows or a configuration profile on macOS, Claude Code ignores most keys in `managed-settings.json` by default. The fix is to put all of the file's keys in that policy or profile too, including the login keys `forceLoginMethod` and `forceLoginGatewayUrl` and the `parentSettingsBehavior` key.

Henrik should not remove the file afterward. He keeps deploying `managed-settings.json`, because on Windows Claude Code can use it when it can't read the registry.